AdWhispr Ads, a plugin for Claude that launches campaigns on Google, TikTok, and Meta from chat, does not start those campaigns running on creation. Its marketplace listing states that every campaign is created paused and passes through a preview-and-confirm step. The listed result is that nothing spends until the user explicitly resumes the campaign.